# Decision guide: which `SDKSystemMessage` fields can you count on?

`SDKSystemMessage` is the init message of the TypeScript Agent SDK. Before reading one of its fields, decide which group the field belongs to.

**Read directly.** These fields are required: `type`, `subtype`, `uuid`, `session_id`, `apiKeySource`, `claude_code_version`, `cwd`, `model`, `permissionMode`, `output_style`, `tools`, `skills`, `slash_commands`, `mcp_servers` and `plugins` (each item is `{ name, path }`).

**Guard first.** These fields are optional: `agents`, `betas`, `capabilities`, `effort`, `fast_mode_state`, `fast_mode_disabled_reason`, `plugin_errors` and `terminal_slash_commands`.

Three common needs depend on optional data, each with a minimum SDK version:

| You want to know | Read | Agent SDK version |
| - | - | - |
| Which commands a remote or mobile menu can hide | `terminal_slash_commands` | v0.3.229 or later |
| Where an MCP server's definition came from | `source` on an `mcp_servers` entry | v0.3.274 or later |
| Which plugins failed to load | `plugin_errors` | Declared in v0.3.283 or later |

For command menus, `terminal_slash_commands` picks out the `slash_commands` entries whose interface is tied to the local terminal, with `exit` as an example. Sending them still works as for any other entry. The field shows up only when non-empty.

For MCP servers, `name` and `status` are always on the entry, while `source` is optional and uses the same values as `source` on `McpServerStatus`.

For plugins, `plugins` alone is not enough. An entry in `plugin_errors` can describe a plugin that never loaded and is missing from `plugins`, or one that loaded without a part such as its hooks file. When no plugin failed, the key is left out.